A nightly pipeline for a bug-triage bot on Claude Opus 5.5 went red: a diagnostic step exited with status 1 and printed two words in capitals. A teammate proposes ignoring the step, since no reasoning was reported lost.

The step was the self-test of `drop_block_probe.py`, the Python probe for preserved thinking on the Claude API, and the words were `NOT WIRED`. The self-test replays a `thinking` block after editing the first user message, with the `thinking-binding-controls-2026-08-01` beta. That edit should produce a `thinking_dropped` entry. When the edited replay comes back with no drop, the probe prints `NOT WIRED` and exits 1.

The absence of a drop is therefore a failure: the check is not running for that request, and every later measurement would be meaningless. The team stops, finds the cause (a wrong model id or a stripped header, for example), and reruns before measuring.